A team that wants followable steps for getting Claude into production, based on what happened in real customer deployments, can find them in a series written by Anthropic's forward deployed engineers. These engineers share the best practices they picked up on those deployments, one post at a time, with entries such as "Building always-on agents" (Nov 13, 2026) and "How to prepare for AI-driven code modernization projects" (Sep 23, 2026). Anthropic publishes the series on claude.com under Claude Resources and calls it Notes from the Field.